**launch-your-agent's rules for handling the Q1 answer**

launch-your-agent, a Claude Code skill for building on Claude Managed Agents, attaches three rules to Q1, its opening question about the job. Claude should let the founder explain first, with one open follow-up. When a request needs something agents truly can't do, such as live phone calls or sub-second real-time reaction, Claude should say so honestly and reshape it to the nearest can-do, while not underselling a UI on top of the agent or gated write-actions. For a pipeline of many jobs, only stage one is built that day.